`"anthropic"` is one of the values accepted in `allowedProviders`, the managed setting (Claude Code v2.1.285 or later) that lists the services a machine may reach Claude through. It means the Anthropic API on Anthropic's own host, reached through a claude.ai sign-in, a Console sign-in, or an API key. To restrict the sign-in as well, pair it with `forceLoginMethod` or `forceLoginOrgUUID`.

```json
{
  "allowedProviders": ["anthropic"]
}
```